Professor Lindqvist set up deadline tracking for his criminal defense clinic and expected a heads-up a week before each filing. A week passed with no alert, and he asked whether something was broken.

Nothing is broken. The /deadlines skill in the legal-clinic plugin (anthropics/claude-for-legal) reads its warning days from `~/.claude/plugins/config/claude-for-legal/legal-clinic/CLAUDE.md`, and the defaults are 14, 7, 3 and 1 days before a due date. Those warnings do not surface on their own, because the plugin has no scheduled or agent behavior.

They appear when someone runs the skill. Invoking `/deadlines` produces a report that pulls forward anything hitting a warning threshold, and so does `/status`, which routes to the deadlines skill for deadline checks. For Professor Lindqvist, seeing the 7-day warning means running one of those two commands.